Reading the traces of a coding agent for a hospital cafeteria ordering app, a developer notices an odd pattern. Asked which files mention a discount code, the agent launches helper agents to explore the repository when one text search would have answered the question. The agent runs on Claude Opus 4.6.

This matches a known trait. Claude Opus 4.6 leans strongly toward subagents, the specialized helpers that Claude delegates work to, and might spawn them where something simpler is enough. Code exploration is a typical case: a direct grep call can be faster and sufficient.

The developer shouldn't assume that moving to Claude Opus 5 removes the issue, since that model also delegates to subagents more readily than prior models. The remedy that Anthropic recommends for excessive use is explicit prompt guidance on when subagents are warranted and when Claude should work directly.